# How to Set Up Claude Code Action with the Direct Anthropic API

Claude Code Action (`anthropics/claude-code-action`) is a GitHub action that answers questions and implements code changes on pull requests and issues. Setting it up by hand against the direct Anthropic API takes three steps, and only a repository admin can complete them.

**Step 1: Install the app.** Add the Claude GitHub app to the repository from https://github.com/apps/claude.

**Step 2: Add authentication.** Store one of two values in the repository secrets:

- `ANTHROPIC_API_KEY`, for API key authentication.
- `CLAUDE_CODE_OAUTH_TOKEN`, for OAuth token authentication. Pro and Max users can generate this token on their own machine:

```bash
claude setup-token
```

**Step 3: Add the workflow.** Copy `examples/claude.yml` from the action's repository into the `.github/workflows/` directory of your own repository.

## Variations on the first two steps

Step 2 can be replaced when you would rather not store a static API key. Workload Identity Federation (WIF) exchanges the workflow's GitHub Actions OIDC token for a short-lived Anthropic access token, and the action uses that token to authenticate to the Claude API. With WIF there is no `ANTHROPIC_API_KEY` secret to create, store or rotate.

Step 1 can be replaced as well. A custom GitHub App that you create yourself can take the place of the official Claude app, which gives you complete control over permissions and access. The action's setup guide names three situations in which you may want this: you need more restrictive permissions than the official app has, your organization's policies prevent installing third-party apps, or you are using AWS Bedrock or Google Vertex AI.